**Some users' new sessions fail since we set a default model**

*I set `defaultModel` in Claude Desktop on third-party (3P), and it works for most of us, but one team's new sessions fail until they switch models by hand. We route through a gateway. What happened?*

Your gateway most likely lists that model but refuses it to those users. `defaultModel` names the model that new sessions start on when the picker comes from model discovery. When the gateway lists the model and then rejects a particular user's requests for it, that user's new sessions fail until the user picks another model. Change `defaultModel` to a model that every one of your users is allowed to use.